**Admin or developer: reading a service account's role**

Two org-level roles are available for a service account as the Anthropic Terraform provider reports it: "admin" and "developer". To find out which one an account holds, a Terraform configuration lists accounts with the `anthropic_service_accounts` data source and looks at each entry of its `items` list. The role is stored there as a read-only String under the attribute name `organization_role`.